**A migrated coordinator that may invent its own helpers**

After a move from the `coordinator` type to `multiagent_20261001` in Claude Managed Agents (beta), an agent left on defaults may delegate to agents it defines itself, which it could not do before. Restoring the old limit takes one setting for direct delegation: `subagents.inline_agents: {"type": "disabled"}`. Workflow runs, the background runs of many agents, do not use the roster, so they need separate treatment when enabled. List the same agents in `workflows.predefined_agents` and set `workflows.inline_agents: {"type": "disabled"}`; that list must then hold at least one agent.